**Finding typos in a Claude Desktop on 3P configuration**

A locked configuration window on Windows doesn't prove that the settings for Claude Desktop on third-party (3P) are spelled correctly, since a misspelled value under `HKLM\SOFTWARE\Policies\Claude` is still treated as machine policy and locks it too. The reliable check is to match every value you set against the value the app reports for that key. Linux (beta) shows the typo directly, flagging it as an unrecognized key under `Parse errors`. On both platforms, the file to read is in the `.zip` exported from **Generate Diagnostic Report**, and it is named `managed-config.txt`.